Counts, durations, the model in use, and the Office app with its platform and version all reach Anthropic's event logging service from Claude for M365. They travel first to Anthropic's server at `pivot.claude.ai`, which passes them on. Every record is named and tagged with the device identifier and a task pane session ID, and a Claude account sign-in adds the account ID and organization ID. These records are the add-in's usage events.